# The Blackbaud connector in Claude: what it reaches

Nonprofit fundraising teams that keep their records in Raiser's Edge NXT can reach that data from Claude through the Blackbaud connector. The connector gives Claude secure access to the fundraising database, and a user works with it in natural language: looking up donor profiles, reviewing gift history, searching events and drafting personalized communications. The integration relies on Claude's ability to use remote connectors, and the information it returns is current, because it is fetched in real time directly from Raiser's Edge NXT.

Access follows the person who is asking. Claude only accesses data that the user's own Blackbaud account authorizes.

Three kinds of record make up much of the daily work.

**Constituent profiles** are detailed donor records that include contact information, affiliations and giving history. A fundraiser might type, "Show me the profile for Jane Smith, including her contact information and recent donations." A lookup of this kind suits preparing for a donor meeting, reviewing a relationship or verifying contact details.

**Gift records** show the amount of a donation, its date, the donor and the associated campaign. Staff use them to review engagement, prepare acknowledgments and analyze giving patterns.

**Fundraising events** can be searched by name or keyword, and Claude retrieves details such as dates, locations and funds raised. The request "Find any events titled 'Annual Gala' and show details including attendance and funds raised" is typical. Event searches serve teams that are planning a future event, comparing performance or researching past activities.